**Q: I'm new to this. If an AI agent is asked to find what was said in a past Zoom meeting, how does the Zoom plugin describe it getting the transcript?**

The partner-built Zoom plugin in Anthropic's knowledge-work-plugins repository calls this the MCP Agent Flow in its Recording & Transcription guide. It belongs to agent mode, which uses the `zoom-mcp` skill, and it has four steps.

First, the agent invokes a search tool. Second, MCP searches meetings or recordings by context. Third, MCP retrieves transcript-capable recording details. Fourth, the agent either fetches the transcript file or uses the summary context that was returned.

This flow begins with the agent's search, whereas the guide's pipeline flow begins when a meeting ends and relies on the `recording.completed` webhook.